**`marketplace.json` for Claude plugins**

`marketplace.json` is the file in a Git repository that lists Claude plugins and lets you distribute them through your own marketplace. After you list a plugin in it, anyone you give the URL to can add the marketplace. They have two places to do so: **Add > Add marketplace** on their plugins page in claude.ai, at https://claude.ai/customize/plugins/yours, or the Claude Code command line. This is one of three distribution routes, alongside your organization and Anthropic's directory.